# Troubleshooting: token refreshes fail in a Linked billing app

Linked billing is a beta Claude API feature that bills a customer's own Claude organization for usage in your product. Two settings of your OAuth app can break refreshes at `auth.claude.com`: the operator service account, which is the account that bills linked customers, and the default workspace, where requests with customers' own access tokens run.

**Symptom: tokens that worked now get `unauthorized_client` on refresh.**
Check whether someone changed or archived the operator service account. After either action, every refresh of a working token is refused with this error.

**Symptom: `invalid_grant` on refresh.**
After an operator change, a token that was already revoked or expired gets `invalid_grant`. After an archive, such a token can get `invalid_grant` or `unauthorized_client`. Another cause is a default workspace that was archived too soon, with no new one chosen yet. In that case, stop refreshing that workspace's customers immediately. Once a new default workspace is chosen, a refresh ends the customer's connection. Customers without a refresh token lose their access token within a few minutes of the archive, yet they remain linked after you choose the new workspace.

**Symptom: code exchanges fail too, and the Console says the service account no longer exists.**
The operator service account is archived. No billing as your app succeeds, and every code exchange is refused, until the app has a new operator. The Console offers a **Delete app** button here. You don't need to delete the app.

**Symptom: the Console can't select a replacement service account.**
This happens when the default workspace is archived along with the operator service account. Contact Anthropic support.